**Found a security bug in Claude Desktop: who do I tell?**

*I think I've hit a vulnerability while testing Claude Desktop in third-party mode. Is there a proper channel for reporting it to Anthropic?*

Report it through HackerOne. Anthropic manages its security program there, and vulnerabilities are submitted with this HackerOne form:

https://hackerone.com/4f1f16ba-10d3-4d09-9ecc-c721aad90f24/embedded_submissions/new

Use that form to send Anthropic what you found in Claude Desktop or Claude Desktop on third-party (3P) mode. If you want background on how the app is designed, the Anthropic Trust Center at https://trust.anthropic.com has security architecture, threat-model and data-flow documentation for both.